An architecture studio's assistant on `claude-opus-5-6` runs daylight simulations for each room of a building, and some take several minutes. The developer set a countdown from the timestamp in the API response, returned every result before it ran out, and still saw Claude's script fail.

The studio uses programmatic tool calling on the Claude API, where Claude's code in a code execution container calls the developer's tools (tool version `code_execution_20260120` or later). A pending call waits about 4 minutes, then raises a `TimeoutError` inside Claude's code. That clock starts when the code makes the call, before the paused response reaches the studio's server, so part of the allowance is already gone on arrival. The `expires_at` timestamp in the paused response's `container` field falls after the timeout. It isn't the deadline, and the simulation result has to go back well within those 4 minutes.